With cURL, nothing picks up your credential for you, so each Admin API request in a Google Cloud Storage setup for Enterprise Frontier Safeguards (beta on Claude Platform) has to state it. Keep the short-lived `org:admin` access token in `$ANTHROPIC_AUTH_TOKEN` and let the shell expand that variable inside the request. The token is sent as a bearer token, which means it follows the word `Bearer` in the `authorization` header.